**Q: Once the demand-draft skill finishes a letter, does it automatically open a new matter in my log?**

Not automatically. As its last step, the demand-draft skill in the claude-for-legal litigation-legal plugin assesses the demand's materiality by heuristic and then offers to create a matter. The decision is yours. If you say yes, it hands off to the plugin's `matter-intake` skill with fields already pre-populated. This step follows the writing of the `draft-v[N].docx` letter and the post-send `checklist.md`, so both files exist by the time you see the offer.